**Q: Where does Anthropic's review-contract skill find our company's negotiating positions, and what should we put there?**

The review-contract skill in the Legal Productivity Plugin (anthropics/knowledge-work-plugins) looks for your organization's contract review playbook in local settings, such as `legal.local.md` or a similar configuration file. According to the skill, the playbook should define three things:

- **Standard positions:** your organization's preferred terms for each major clause type.
- **Acceptable ranges:** terms that can be agreed to without escalation.
- **Escalation triggers:** terms that require senior counsel review or outside counsel involvement.

Loading this playbook is the third step of the workflow, after the contract is accepted and context is gathered, and each material clause is then analyzed against the playbook position.